**Moving Claude Desktop data to another computer in Claude for Government**

A member who switches machines can carry Claude Desktop data over as a zip file, exported on one computer and imported on the other. That file has no encryption. In Claude for Government the ability is disabled until an administrator enables it, and it requires Claude Desktop 6.6395.0 or later. The switch to turn on in the **Config** page is **Export and import between computers**.